When a code-review pipeline verifies, deduplicates, or ranks findings in a later stage, the model at the finding stage should be told in plain terms that its task is to cover all issues and leave filtering alone. Separating confidence filtering from bug finding in this way often helps with Claude Opus 4.8. A later stage is not a prerequisite: a prompt telling Claude Opus 4.8 to report every issue because a separate verification step will filter them can also be used in a harness with no such step.